**Does `prompts/get` in MCP give me back a plain string?**

It gives you structured messages instead. In Model Context Protocol (MCP) specification version 2026-07-28, the example resolved result contains `"resultType": "complete"`, a `description`, and a `messages` array. Each message has a `role` and a `content` object:

```json
{
  "jsonrpc": "2.0",
  "id": 2,
  "result": {
    "resultType": "complete",
    "description": "Code review prompt",
    "messages": [
      {
        "role": "user",
        "content": {
          "type": "text",
          "text": "Please review this Python code:\ndef hello():\n    print('world')"
        }
      }
    ]
  }
}
```

The wording of this `code_review` prompt sits in the `text` field of the message's `content`, with the code supplied by the client included. The `role` is either "user" or "assistant", and text is only one content type, since image and audio content also exist.